Only the patterns area of a yarn shop's site matters to a knitting helper, so the developer writes `example.com/patterns` into the settings for both searching and page reading. She also tries `example.com/patterns?level=easy`. Claude Managed Agents rejects the agent with a 400 `invalid_request_error`.

A path suffix is accepted only in `web_search` domain entries, and it may not contain spaces or any of `?`, `#`, `$`, `,`, `|`, `^`, `!`. A `web_fetch` entry cannot carry a path at all. This version passes both rules:

```json
{
  "type": "agent_toolset_20260401",
  "configs": [
    { "type": "web_search", "name": "web_search", "enabled": true,
      "allowed_domains": ["example.com/patterns"] },
    { "type": "web_fetch", "name": "web_fetch", "enabled": true,
      "allowed_domains": ["example.com"] }
  ]
}
```

The search provider matches the suffix as a URL pattern, so a plain hostname such as `example.com` is the preferred form for `web_search` too.